An accessibility specialist at a school is inspecting the markup of a math check that includes a number-line figure, and she wants to know what labels it should carry. The checklist in the `k12-check-for-understanding` skill, from Anthropic's k12-teacher-skills repository, specifies them.

Every figure must carry `<title>` and `<desc>` along with `role="img"` and `aria-labelledby`. The requirement covers both files Claude produces, the student check and the teacher guide, so she should find the same four pieces on the figure in each. The same checklist line adds a consistency rule: item text and choice order must be identical between the two files. A teacher reading the guide therefore sees each question worded, and its choices arranged, as on the student copy.